**`refresh_token` in device-code bootstrap mode**

`refresh_token` is an optional value that a Claude Desktop bootstrap server in device-code mode may return when `inferenceGatewayBaseUrl` shares the `bootstrapUrl` origin, so that the same sign-in serves inference. It can come with `refresh_token_expires_in`, given in seconds. As the access token nears expiry during use, the app renews it with an RFC 6749 `grant_type=refresh_token` POST to `token_endpoint` instead of interrupting the user. At launch, an already expired access token still leads to a sign-in request for the configuration fetch. To revoke the refresh token and force a fresh sign-in, answer `400` with:

```json
{"error":"invalid_grant"}
```